**I'm new to Zoom's Windows Meeting SDK, and I have the caption controller now. How does the caption text actually reach my code?**

You register an event listener. Pass it to `IClosedCaptionController::SetEvent(listener)`, then confirm that the returned `SDKError` equals `SDKERR_SUCCESS`. The Zoom plugin in Anthropic's `knowledge-work-plugins` repository shows this with its own class, `ClosedCaptionControllerEventListener`, which implements `IClosedCaptionControllerEvent`. Its constructor gets two lambdas: the first handles transcription text with a `speakerId`, and the second handles manual captions with a `senderId`. Here `g_captionController` is your `IClosedCaptionController*`, and `g_captionListener` holds the listener.

```cpp
g_captionListener = new ClosedCaptionControllerEventListener(
    [](const std::wstring& text, unsigned int speakerId) {
        std::wcout << L"Speaker " << speakerId << L": " << text << std::endl;
    },
    [](const std::wstring& text, unsigned int senderId) {
        std::wcout << L"Caption: " << text << std::endl;
    }
);

SDKError err = g_captionController->SetEvent(g_captionListener);
if (err != SDKERR_SUCCESS) {
    std::cerr << "Failed to set caption listener: " << err << std::endl;
    return;
}
```